**`components`, `content_scan` and `created_by` in the Create Plugin example**

`components`, `content_scan` and `created_by` are fields of the Plugin object returned by Create Plugin (`POST /v1/organizations/plugins`, Claude Enterprise only). In the example response, a component has `description`, `name` and `type`; the scan has `assessment`, `reason` and `status`; and the creator is a `user_actor` with `email_address` and `user_id`.

```json
"components": [
  {"description": "description", "name": "review-pr", "type": "skill"}
],
"content_scan": {
  "assessment": "warn",
  "reason": "credential_exposure",
  "status": "completed"
},
"created_by": {
  "email_address": "user@example.com",
  "type": "user_actor",
  "user_id": "user_01WxYzAbCdEfGhJkMnPqRsTu"
}
```